If the first attempt at a Claude API request hangs and the only limit set by the caller is a 5-minute context timeout, that attempt can use up time that the retries would have needed. In the Anthropic Go SDK the context timeout is one budget shared by all attempts, and a retry doesn't reset it. Capping each attempt individually is the job of `option.WithRequestTimeout()`, passed below after the request parameters, `params`:

```go
ctx, cancel := context.WithTimeout(context.Background(), 5*time.Minute) // all retries together
defer cancel()

client.Messages.New(ctx, params, option.WithRequestTimeout(20*time.Second)) // each retry
```